Learning that a customer-owned storage bucket has a problem, and later that the problem has cleared, became possible by webhook on November 23, 2026. The signal comes from a check that Anthropic performs on the bucket each day. A failed check produces the event `external_storage.failed`, and a pass after a failure produces `external_storage.recovered`. Claude Platform delivers them through organization webhooks, in beta at the time.